An ad operations manager had years of scattered notes about which ads his team accepts, and he wanted a model for arranging them into one document.

The sample Ad Creative Acceptance Policy in Anthropic's claude-cookbooks content moderation example, written for the made-up Northwind Media Network, shows one arrangement. It consists of numbered clauses in five sections:

1. Restricted categories (1.1 to 1.4): alcohol; gambling and betting; financial services; weight loss, supplements and pharma.
2. Claims and substantiation (2.1 and 2.2): superlatives and comparative advertising.
3. Creative quality (3.1 and 3.2): text overlay and advertiser identification.
4. Audience safety (4.1 and 4.2): unset minimum age and apparent minors.
5. Regional and channel requirements (5.1 to 5.3): New Jersey, email and self-serve accounts.

The numbered clause is the working unit in that example, since a compiler's job is to turn each one into one or more machine-checkable rules.